**Won't agent-style tasks burn through more tokens than chat? What can an Enterprise admin do about it?**

They can, depending on the task. Anthropic notes that agentic work in the unified Claude experience, which brings chat and Claude Cowork together, may use more tokens than a quick chat. Claude Enterprise admins have four controls for managing this usage. Efficient mode keeps the experience on Sonnet and Haiku models. Model entitlements determine which models a role can use. Spend limits apply at the organization, group, and member level, and pooled group budgets give a group one shared monthly amount. Since Claude Enterprise pricing is usage-based, these four settings are how admins manage what the extra token use costs.